**Building a multi-file report in a single Claude conversation**

A report or analysis often involves several documents, such as a dataset, a spreadsheet model, a written summary and slides. You don't need a separate chat for each one, because Claude can work with more than one file in the same conversation. That ability comes from code execution and file creation, which is available to Free, Pro, Max, Ultra, Team and Enterprise users on the web, Claude Desktop and Claude Mobile.